**Skipping step 7 in rfq-to-quote**

Skipping step 7 is one of two options that the `rfq-to-quote` skill, part of the Claude for Manufacturing plugin, provides when Fusion is not connected; the other is a hand-entered feature list. Step 7 is the design step that produces a geometry estimate for a quote line. When it is skipped, no geometry estimate exists, so the hours ladder (the ranked set of bases that hours can come from) starts at whatever rung is available. That means recorded actuals where they exist and first principles otherwise, and the basis used is labelled. The line still stops at Gate 3.